Claude Code 2.1.337 improved tool calls in two ways. After compaction, on third-party providers or with telemetry or feature flags turned off, MCP tool calls work better: Claude now knows which tools it had loaded and can load them again. The release also improved detection of streamed replies damaged on the way, so fewer tool calls run on incomplete input.